Claude Console's visual interface for Claude Managed Agents covers the work that can come before any programming: creating an agent, configuring it and testing it. A developer iterates on the configuration interactively there. When the agent behaves as expected, the work shifts to the developer's own code, which runs the agent through the API. Managed Agents and this Console agent builder are both in beta.